A team lead reviewing a pull request sees that the new Zoom chat bot acts on any request that reaches its address. The author says the check on who sent it can wait until later. The Team Chat webhook guide in the Zoom plugin, a partner-built Claude plugin, disagrees, and marks the point as critical: "Always verify webhook signatures to prevent unauthorized requests." Webhooks are the POST requests Zoom sends to the bot's endpoint, and each carries a signature in the `x-zm-signature` header. Without verification, the guide warns, anyone can send fake webhooks to the endpoint, potentially triggering unauthorized actions, causing denial-of-service attacks or accessing sensitive data. The fix is to compute the expected signature with the secret token, accept the request if it matches and reject it otherwise. The guide's own handler does this as its first step.